**Q: I'd assumed that on Google Cloud you need the Anthropic managed version to get the full range of Claude models in the Messages API. True?**

That assumption doesn't match the listed support. Claude Models on Google Cloud comes in two versions, Anthropic managed and Google managed, and the Messages API shows the same entry for both: status "Available", models "All models". Neither version is listed with a smaller model set than the other. This statement covers Messages API support only, so it doesn't mean that the two versions are alike in every other respect. Listed Messages API availability simply isn't a point on which they differ.